Replying to reviews in public, messaging lapsed customers and changing prices in response to a rival are all actions that a weekly growth brief could suggest but should not carry out on its own. Anthropic's Small Business plugin draws those lines in its marketing-monday skill: review responses need per-review approval before posting, win-back sends are left to `/reactivate`, and when competitor intel points toward a pricing or campaign move, Claude is told to make a recommendation and go no further.